Four lines on a hotel group's monthly report missed plan: room revenue, blended gross margin, payroll, and general overhead. The new analyst, Tomas, suspects that one method will not explain all four and wants to know which approach suits which line.

The variance-analysis skill in Anthropic's finance plugin (repository anthropics/knowledge-work-plugins) sets out four decomposition techniques, each a way of splitting the gap between actual and budget into its causes:

- **Price/volume**: for revenue, cost of goods, and any metric that can be expressed as Price x Volume.
- **Rate/mix**: for blended rates across segments with different unit economics.
- **Headcount/compensation**: for payroll and people-cost variances.
- **Spend category**: for operating expenses when price/volume is not applicable.

Tomas can match them directly: price/volume for room revenue, rate/mix for the blended margin, headcount/compensation for payroll, and spend category for overhead. The skill asks that a qualified financial professional review such analyses before reporting.